To let Claude reach Medidata platform data from a personal account, an individual user opens Settings and goes to Connectors. There the user locates "Medidata", clicks "Connect", and completes authentication by following the instructions. That sequence connects the Medidata connector for the user. Organization Owners on Team and Enterprise plans have a separate path under Admin settings > Connectors for adding it to a team.